**Decision guide: will this change to the Anthropic TypeScript SDK affect users?**

These questions follow the rules in CLAUDE.md, the contributor guide of the anthropic-sdk-typescript repository.

**Can a user import the thing being changed?**
If it is reachable without going into `src/internal/` or `src/lib/internal/`, it is public, whether or not it was ever documented. The package's `exports` map exposes every other module. For that reason new things begin unexported or in `src/internal/` and become public only by a deliberate choice.

**Do two options conflict?**
Raise an error, not a warning. One condition applies: if the SDK used to ignore the option, rejecting it is a breaking change, so the option is deprecated first.

**Is a name or option being deprecated?**
Mark it `@deprecated` in its doc comment. A deprecated option also logs a deprecation message when it's passed.

**Does only `tsc` notice the change?**
A running program won't break, but a user's build can fail. Avoid such a change where you can, and call it out in the PR where you can't.

**What does CI check?**
The `detect-breaking-changes` job checks out the generated tests from the base and runs `./scripts/lint` to see whether they still type-check against your branch.

**Is the branch ready to push?**
Run the formatter first:

```sh
./scripts/format
```

The repository's package manager is pnpm. For a quick check, the tools to call directly are `prettier`, `eslint`, `tsc`, `vitest`, and `pnpm`.